Sometimes Claude's first reply contains no request for the Wolfram Alpha tool, meaning its `stop_reason` is not `"tool_use"`. The Claude Cookbook's Python recipe (April 3, 2024) then treats that first reply as the response with `response = message`. In both cases, tool call or not, the code walks the response's content blocks, stops at the earliest text block, and stores its text in the variable `final_response`.

```python
# when no tool was requested
response = message

final_response = None
for block in response.content:
    if block.type == "text":
        final_response = block.text
        break
print(f"\nFinal Response: {final_response}")
```